**Where Claude reads without asking in the Claude tab**

Reading from Slack, Notion, monday.com, Linear, Intercom, HubSpot, Figma, Canva, Box, Atlassian, or Asana takes no approval when the vendor runs the MCP server itself and the tool is marked read-only with no policy entry. The same goes for Google's own Slides, Sheets, Drive, Docs, Calendar, and Gmail servers, and for Microsoft 365 through the local connector or the remote one at `microsoft365.mcp.claude.com`. With Granola and Descript, only part of the read-only tools get this treatment. These are among the servers that the Claude tab of Claude Desktop on 3P recognizes for prompt-free read-only tools from version 20.3155.0.